**Q: My parser crashed on a Claude Admin API key object because there was no identity attached. Shouldn't every API key point to a user?**

No. The `principal` field, which gives the identity that a key acts as, depends on the key type, and it is `null` for a workspace key. Admin API responses use three forms:

| Key type | `principal` |
| --- | --- |
| Personal key | `{"type": "user_actor", "user_id": "user_..."}` |
| Service account key | `{"type": "service_account_actor", "service_account_id": "svac_..."}` |
| Workspace key | `null` |

Only a personal key names a user. A service account key acts as a service account, which is a non-human identity with an `svac_...` ID. Have the parser test for `null` first, then branch on `type` to choose between `user_id` and `service_account_id`.